After a small deploy, a coding assistant built on Claude Opus 5.6 starts failing with 400 errors, but only in sessions that were already open. The deploy fixed a typo in one tool description, and the app replays each session's history, including Claude's earlier thinking blocks (its reasoning content from previous turns).

The typo fix is the cause. Editing a tool's entry in `tools[]` mid-conversation restarts the prompt cache and invalidates the earlier thinking blocks. Sending those blocks back returns a 400 on every account on Claude Opus 5.6, Claude Sonnet 5.6, Claude Fable 5.2 and Claude Mythos 5.2, and possibly on other models that run the check.

Leave `tools[]` as first sent in open sessions. The corrected text can ship in new conversations, or, under the beta header `inline-tools-2026-09-15`, arrive as a `tool_addition` block carrying a `tool_definition` in an appended system message.